# The three parts of InHeat Control compared

The InHeat Control plugin for Claude, published on the claude.com marketplace for InHeat customers in the European Union, bundles one connector, one skill and one command. Each has a separate job.

| Component | Type | Role |
|---|---|---|
| Inheat Control | Connector | It connects to `ai.inheat.hu`. |
| control | Skill | It explains how to answer InHeat questions with the connector, and how to connect it. |
| `/project-health` | Command | It produces a weekly health report for one InHeat project. |

The connector and the skill are closely related. Inheat Control supplies the link to `ai.inheat.hu`, whereas "control" supplies guidance for Claude on working through that link. The guidance has two halves. One deals with answering questions about InHeat projects, buildings, apartments, controllers, heating zones and meters, and the other deals with getting the connector connected.

Scope is what separates the skill from the command. Six kinds of subject come under "control", from meters and heating zones to projects, and the output is an answer to a question. By contrast, `/project-health` has a defined product and a defined target: a health report, weekly in period, about a single project.

Projects are the one subject that both descriptions mention. A question about an InHeat project belongs to the "control" skill, and the weekly health report on that project comes from `/project-health`.